`promptCacheTtl` is a Claude Code settings key that chooses how long the prompt cache holds the main conversation. The main conversation here means interactive turns, `-p` turns, and Agent SDK turns, along with the helpers Claude Code runs inline with them. The value is a string: `"5m"` holds the cache for five minutes and `"1h"` holds it for an hour. The key works in any settings file (User, Project, Local, or Managed) and needs Claude Code v2.1.242 or later.

```json
{
  "promptCacheTtl": "1h"
}
```